**Two namespaces both have `MessageCreateParams`. How do I pick for my Claude project in C#?** *IntelliSense offers me both and I'm honestly just guessing.*

Check one thing about the Claude API feature you are using: does it sit behind an `anthropic-beta` header? The answer settles both the `using` line and the method you call in the Anthropic C# SDK.

- Behind a beta header: `using Anthropic.Models.Beta.Messages;` and `client.Beta.Messages.Create`.
- Not behind one: `using Anthropic.Models.Messages;` and `client.Messages.Create`.

Context editing, task budgets and the advisor tool take the beta route. Web search, tool search and the memory tool take the non-beta route. The namespace and the client path travel as a pair, so the `MessageCreateParams` you construct should come from the namespace that matches the path you call.